To keep vendor positions from being applied to a contract in which the company is the customer, or the reverse, Anthropic's commercial-legal plugin forbids mixing the two sides of its playbook. Before assessing anything, a reviewing skill has to work out whether the company is selling (sales-side) or buying (purchasing-side). Whose paper the contract is on usually settles the question, and the skill is told to ask when it does not. The skill then reads the matching playbook. This rule is stated under the Playbook heading of the practice profile that the cold-start interview writes.